Cutting a candidate early is governed by two choices made before any result is visible: which eval tasks it will be run on, and how large a shortfall against the quality bar removes it. The shortfall might be set, as one example, a few points beyond the quality noise measured from two side-by-side baseline runs. When many latency changes to a Claude API workload go through a measured latency search, both choices are recorded with the difference-in-seconds rule, and they define the quick first pass.